**Post-incident review: duplicate agents piling up (Claude Managed Agents, Go SDK)**

*Summary.* A support-ticket service written in Go created a new Claude Managed Agents agent for every ticket it processed, so the list of agents grew with traffic and every entry had the same configuration.

*Background.* In Managed Agents, an agent is a persistent object that carries the `Model`, `System` prompt and `Tools`. A session is started against an agent that already exists and names it in its `Agent` parameter. A session never replaces the creation step, which in Go is `client.Beta.Agents.New()`.

*Cause.* The author knew that an agent must exist before a session, and met the rule by calling `client.Beta.Agents.New()` directly ahead of `client.Beta.Sessions.New()` in the ticket handler. The order was right and the placement was wrong. Agents persist, so one creation is enough: the returned ID is stored and passed to every later session.

*Fix.*
1. The create call was removed from the request path.
2. The agent and its environment were written as files in version control and synced with `ant apply`, a command of the Anthropic CLI. This is the recommended way to define both.
3. The handler now starts sessions with the stored agent ID and does nothing else.

*Ownership after the fix.* Creating and updating agents and environments is the control plane, and the CLI owns it. Starting sessions with the stored ID is the data plane, and the Go service owns it.

*Alternative considered.* Creating the agent in Go remains valid when provisioning must be programmatic. In production that call belongs in setup. The team had no such need and chose files.